At a public library, a touchscreen kiosk suggests books to visitors by asking Claude. Its C# developer wants every call from the kiosk to name the same workspace, and wants that ID written in one place only.

With the Anthropic C# SDK, the ID travels in the `anthropic-workspace-id` HTTP header, and the place to set it once is `ClientOptions.ExtraHeaders`, a dictionary of headers sent on every request from the client. Add `using Anthropic.Core;` and hand the options to the constructor. Setting `ExtraHeaders` in an object initializer on `AnthropicClient` itself won't compile.

```csharp
using System;
using System.Collections.Generic;
using Anthropic;
using Anthropic.Core;
using Anthropic.Models.Messages;

AnthropicClient client = new(new ClientOptions
{
    ExtraHeaders = new Dictionary<string, string> { ["anthropic-workspace-id"] = "wrkspc_..." },
});

var message = await client.Messages.Create(new MessageCreateParams
{
    Model = "claude-opus-5-6",
    MaxTokens = 1024,
    Messages = [new UserMessageParam { Content = "Suggest three sea-voyage novels." }],
});
Console.WriteLine(message.ID);
```